**Q: What does each research subagent get handed in asset-comps, and what does it have to hand back?**

The asset-comps skill in Anthropic's anthropics/life-sciences repository tells Claude to give every subagent the content of `references/00-research-standards.md`, the actual list of competitors to research (not placeholders), the subject asset profile, and the sources to use. One subagent is assigned the subject asset itself, the asset that the competitors are compared against.

In return, subagents write their findings to markdown files in `<workdir>/waypoints/`, with names such as `research-level1-[target].md`. They list any PDFs worth downloading, and each file ends with a section holding their `anomaly_flags` under this heading:

```
## Anomalies
```